A custom connector in Claude Tag handles Atlassian setups that the **Jira & Confluence** entry doesn't cover. One such setup is Atlassian Data Center, the self-hosted product, which authenticates with a personal access token sent as a Bearer header. To add a Data Center instance, choose the **Bearer** credential type and enter the instance's hostname under **Allowed websites**. In an Anthropic-hosted environment, the instance must be reachable from the public internet.